Sometimes the work to run from Claude Code agent view is a plain shell command rather than a task for Claude. Agent view (research preview, opened with `claude agents`) can run it as a background job that takes a row in the list, where it is available to attach to, watch, and detach from. To get a job instead of a new Claude session, begin the input at the bottom with an exclamation mark, in the form `! <command>`.